**Q: I'm a first-year analyst and I've been asked to load our deals into the deal-tracker skill from Anthropic's investment-banking plugin. What information should I have ready for each one?**

Have eight things ready. In its Deal Setup step, the deal-tracker skill (repository anthropics/financial-services) tells Claude to capture the deal name or code name, written as "Project [Name]", and the client, meaning the seller or buyer name. It also asks for the deal type, the bank's role, and the deal size, which it defines as expected enterprise value. The remaining three are the deal's stage, the team assigned (MD, VP, Associate, Analyst) and the key dates. Claude is told to collect this set for each deal being tracked.